Six tools cover signature requests when Claude manages e-signatures from a chat. Two have "send" in their names: `send_signature_request_on_lumin` and `lumin_send_signature_request_from_template`. Two end in `by_id`: `get_signature_request_on_lumin_by_id` and `cancel_signature_request_on_lumin_by_id`. The last two are `remind_signature_request_signers` and `lumin_get_signature_request_file`. This group comes from Lumin, a plugin listed on the Claude marketplace for creating agreements, sending them for signature and tracking them through to completion.